# How to limit the folders Claude can use in Claude Desktop on 3P

Claude Desktop on 3P (third-party) reads its folder limits from the managed-configuration key `allowedWorkspaceFolders`, shown in the app as "Allowed workspace folders". The key is an array of objects and has been available since version 1.2581.0.

**1. Decide whether to set the key.** Left unset, it allows all folders. An empty list allows none. Claude can read and write in every folder you list, unless that entry's `mode` is `ro`.

**2. Write one object per folder.**

```json
{
  "allowedWorkspaceFolders": [
    { "path": "~/projects", "isDefaultSelected": true },
    { "path": "~/reference", "mode": "ro" }
  ]
}
```

- `path` is required. It is an absolute folder path, and its subfolders are included.
- `isDefaultSelected` is an optional boolean. The folder appears as a chip on the new-task page and the trust prompt is skipped. Users can remove the chip.
- `mode` is optional and takes `rw` or `ro`.

**3. Use only the supported per-user prefixes.** A path may begin with `~` or with `%OneDrive%`, `%OneDriveCommercial%`, `%OneDriveConsumer%`, `%APPDATA%`, `%LOCALAPPDATA%`, `%USERNAME%` or `%XDG_DOCUMENTS_DIR%`. These expand for each user. Any other variable adds no folder, and neither does a variable that is unset.

**4. Leave the home folder out.** It holds SSH keys and shell start-up files, so list a subfolder such as `~/projects` rather than `~` itself.

**5. Know the limit in Code.** The list only partly limits the shell commands that run in Code sessions. On Windows, for example, only Claude's file tools follow it.